**Adding one task and receiving its ID**

To add one item to its task list, Claude in a TypeScript Agent SDK session supplies a subject and a description and gets an assigned ID back. The tool that does this is `TaskCreate`, with input type `TaskCreateInput`. A minimal input holds only the two mandatory strings:

```json
{ "subject": "Fix login bug", "description": "Correct the redirect after sign-in" }
```

An `activeForm` string and `metadata` of type `Record<string, unknown>` can be added. Opting in is necessary on any model besides Claude Opus 4.7, Claude Sonnet 4.6, Claude Haiku 4.5 and earlier models (SDK v0.3.268 onward).